**Q: I'm writing an internal readiness checklist for our ops team. What has to be true on each side before we connect a customer's own bucket to Enterprise Frontier Safeguards?**

Split the list in two. For the customer: you've onboarded them, and Anthropic has approved their user profile. For your organization on Claude Platform: whoever does the setup holds the Organization Admin role, and you've checked the organization's access to Enterprise Frontier Safeguards (EFS). Add one conditional line as well. If you're going to register the customer's own encryption key, check your organization's access to customer-managed keys too.